A developer joins a team that runs a recipe-suggestion app on the Claude API. She is asked to look over a colleague's eval, the set of test cases and grading code that scores prompts and models. She notices that it has few cases and skips an entire cuisine category, and her first draft reads like a report card.

An eval audit report should serve a different purpose: surfacing things worth a second look. The person who built the eval almost always has context that an outside auditor lacks, such as a constraint, a deadline or a deliberate trade-off. The colleague may have kept the set small to meet a launch date. She rewrites the draft so that each item raises a point for the author to weigh against what he knows, and she removes the verdicts on his work.